Granting Anthropic access to your encryption key comes first, ahead of attaching that key to a workspace through the Anthropic Terraform provider. Next you choose which attachment steps to follow. It can be tempting to go by the place that holds the key, but that isn't the deciding factor. The steps follow from the platform configured in your Terraform provider block.